**Design note: which request paths get client-side fallback**

*Context.* Our application calls Claude through the Java SDK. We are adopting client-side fallback, beta middleware that is set once on an SDK client and retries a refused Messages API request on the next model in a list. Since it applies to everything that a client sends, we sorted our request paths by how they interact with it.

*Plain beta Messages calls.* These use the client that has the middleware and need no retry code.

*Tool runner loops.* The tool runner relies on message threads unless told otherwise, and a fallback retry fails whenever the request is continuing a thread. With that default in place, we don't count on fallback for these loops.

*Streaming on Claude Haiku 5.5.* This model's refusals have no credit token. Java belongs to the group of SDKs, with TypeScript, C#, and Ruby, that never retry such refusals in a stream. Moving this path to Python, Go, or PHP would help only in part, because those SDKs retry solely before output has started. The streaming handler therefore checks the stop reason on every final message.

*Resumable Messages.* Calls with `resumption` turned on, and calls that use the SDK helpers' automatic resume, can't run with the middleware. They stay off the fallback client.

*Requests with `fallbacks`.* Setting that parameter on the middleware client raises an error, so these requests go through a client without middleware.

*Result.* The application keeps two clients, one with the middleware and one without, and each request path is assigned to one of them.